**Decision Guide: Does the Zapier Connector for Claude Name Your App?**

The Claude marketplace listing for the Zapier connector names specific apps for specific jobs. Start from what you want done and find the matching case.

**If you want to publish a post,** the listed destinations are Facebook Pages, Instagram, LinkedIn, Pinterest and Google Business Profile. A suggested request is "Post this update to our LinkedIn company page." The same social and ads category covers YouTube, Google Ads and Google Analytics.

**If you want records in a sheet, base or workspace,** look at the files and tasks category, which includes Google Sheets, Airtable and Notion. The listing suggests, "Sync two apps so new Shopify orders land in Google Sheets."

**If you work with stored files,** that category names Google Drive, OneDrive and Dropbox.

**If you track tasks,** it also names Asana, Trello, ClickUp and monday.com.

**If your form or site tool is missing from the job categories,** check the listing's line of additional apps, which includes Tally, Squarespace Forms, Wix, Gravity Forms and Webflow.

**If you need other everyday tools,** that line continues with Calendly, Buffer, RingCentral, Google Calendar and Google Docs.

**If the job calls for a webhook request,** Webhooks by Zapier supports two methods, GET and POST.

**If your app is not named at all,** it may still be reachable, because the listing puts the connector's total at 10k+ apps.